**Read-only memory stores on a self-hosted worker**

Attach a memory store to a Claude Managed Agents (beta) session with `access: "read_only"`, and on a self-hosted SDK worker the file tools can reach its local directory while `write` and `edit` refuse paths inside it. That comes from two `AgentToolContext` lists: the directory is in `allowed_roots`, like the session's other store directories, and in `read_only_roots` too. The rule is not a sandbox and leaves `bash` unconstrained. You add neither entry by hand, since `EnvironmentWorker` makes both.